Sending Zoom chat messages under a bot's identity begins with a token from the Client Credentials grant. The Zoom plugin's `build-zoom-team-chat-app` skill, in Anthropic's knowledge-work-plugins repository, requests it like this, where `credentials` is the Base64-encoded `CLIENT_ID:CLIENT_SECRET` pair:

```javascript
const response = await fetch('https://zoom.us/oauth/token', {
  method: 'POST',
  headers: {
    'Authorization': `Basic ${credentials}`,
    'Content-Type': 'application/x-www-form-urlencoded'
  },
  body: 'grant_type=client_credentials'
});
```

The bot then posts with `POST https://api.zoom.us/v2/im/chat/messages`, under the auto-added scope `imchat:bot`. This bot-level route is the Zoom Chatbot API.